Windows users following the MCP tunnels quickstart on Claude Platform (research preview) create two YAML files from PowerShell here-strings, which are multi-line string literals. The file `config/mcp-proxy.yaml` refers to the tunnel's domain through `$env:TUNNEL_DOMAIN` and is written from a double-quoted `@"..."@` block. The Compose file, `docker-compose.yaml`, comes from a single-quoted `@'...'@` block instead. Either block is saved to disk by piping it to `Set-Content -NoNewline -Encoding ascii -Path` followed by the file's path.